Parents using a summer-camp registration site report that the enrollment helper will not open a new conversation. The developer sees that the agent, hosted on self-hosted Claude Managed Agents, was stopped automatically overnight, and she considers restarting the whole server.

The stop came from **Auto-pause**, the risk detection setting that pauses agents, and it has its own undo. An administrator opens that agent's page in the console and clicks **Resume**.

Two limits apply. The pause ended the sandboxes of all the agent's sessions, and resuming does not restore them. The next risk detection check can also pause the agent again. For that reason, it helps to open the **Risk detection** page, select the risk and then a session, and read the finding, the evidence, and the recommended fix, so the cause can be dealt with along with the resume.